On a single project, data analysis might belong to one AI agent, enforcement of the design standard to a second, and research synthesis to a third. Agents carry their own credentials, skills and tool access, while the humans and agents together use one roster, one set of artifacts and one working space. Anthropic describes this arrangement in "Building effective human-agent teams" as Lesson 2, a defined role and the right tools for every human and agent.